Two icons sit unused in the design file for a car dealership group's Claude Enterprise workspace browser: a stack for projects that group chats, and a hub for projects where Claude runs tasks from one ongoing conversation. The developer expected separate lists for each style, yet every project arrives in one response looking alike.

That is how the Compliance API behaves. List projects and the other project endpoints return classic projects and projects in the new projects experience together, with identical fields. The `is_coordinated` field exists to separate them: `true` for the new projects experience, `false` for a classic project.

In Python, once a project's JSON is parsed into a dictionary:

```python
icon = "hub" if project["is_coordinated"] else "stack"
```

The requests need a Compliance Access Key with the `read:compliance_user_data` scope. An Admin API key gets 403 Forbidden.